**Building notifications with Claude: which plugin to look for**

Someone who wants Claude's help building notifications with Knock can find a plugin for that job in the plugin marketplace on claude.com. It supplies skills, which cover tasks like creating notification workflows or planning product messaging, along with MCP tools reached through mcp.knock.app. The plugin is simply called Knock, and its page is at https://claude.com/marketplace/plugins/knock.